**Debugging context issues yourself in Claude Code**

Users who ran into context issues in Claude Code gained a self-serve debugging aid on August 22, 2025, when version 1.0.86 shipped. It took the form of a slash command. People using Claude Code through Bedrock or Vertex had it enabled for them afterward, in version 1.0.126 on September 26, 2025. The command is `/context`.